A penetration tester, Siobhan, probes an agent's network exit. Her diagnostic echo requests return 405, and when she opens many encrypted connections at once, new ones start returning 503. The exit is srt-proxy, the standalone HTTP proxy of Anthropic's Sandbox Runtime, and both results match its refusal codes, given in the `X-Deny-Reason` header. A `TRACE` or `TRACK` request gets 405 with `method_refused`, whether it is sent on plain HTTP or inside a TLS-terminated tunnel. The decider, the separate process that normally rules on each request, is not asked about these methods. The 503 carries `too_many_tunnels`, which means that more TLS-terminated tunnels than the limit are open. In srt-proxy that limit is fixed at 256 tunnels at once.